Pixeltable is a plugin listed in the Claude marketplace on claude.com. It helps users build multimodal AI applications with Pixeltable's declarative table framework. The marketplace listing summarizes its scope as tables, computed columns, embedding search, user-defined functions (UDFs), tool-calling agents, and integrations with 25+ AI providers. The plugin ships with two specialist agents and two slash commands.